A setup script written by Dmitri, an infrastructure engineer at a game studio, runs three steps in parallel: it registers the identity provider, makes the machine account, and links the two. On some runs the linking step comes back with a 400 error.

That linking step is the Claude API's Create Federation Rule call, `POST /v1/organizations/federation_rules`. It refers to a federation issuer through `issuer_id` and to a service account through `target.service_account_id`. Both must already exist, and both must be in the same organization as the rule. An invalid reference is rejected with 400. The workspace reference in the request is validated as well.

Dmitri makes the script sequential, so that the issuer and the service account exist before the rule is created. He also checks that the IDs were not copied from a different organization and that `workspace_id` names a real workspace.